Claude becomes more capable when it can work directly in the systems that a team already relies on, such as an issue tracker or a chat tool. Who decides what it can reach? The user does, by controlling permissions and access. In Claude Cowork, each tool is made available by adding a connector for it, and a task that involves several tools means adding a connector per tool.